Admins who want Claude's settings ready for a public Slack channel no longer have to wait for Claude to join that channel first. Anthropic announced this advance setup as a beta feature in the Claude changelog on Oct 20, 2026. The change belongs to Claude Tag, whose admin settings hold the channel configuration, and the entry's title is "Set up Claude for a public Slack channel before it joins".